A plugin skill's frontmatter `name` may already begin with the plugin's own prefix, as in this line from a skill in a plugin called `my-plugin`:

```yaml
name: my-plugin:fancy
```

On Claude Code v2.1.246 or later, the prefix isn't added a second time, so the command is `/my-plugin:fancy`. Earlier releases from v2.1.216 through v2.1.245 behaved differently: Claude Code doubled the prefix when the `name` already carried it.